**Q: Found this in a teammate's Python script for Claude Tag and I can't tell what the three `None` values accomplish. Can someone explain?**

```python
client = anthropic.Anthropic()

domain = client.beta.organization.claude_tag.bundles.domains.update(
    "apr_01Tk7mWb4XcQ9dF2yLs8Vn3e",
    bundle_id="capp_011CZkZjLP1cWxj5EtMmdgbq",
    match={"ports": None, "methods": None, "path_patterns": None},
    action={"type": "block"},
)
```

That call converts an allow entry in a Claude Tag Bundle into a block entry that covers every request to the entry's hosts. The three keys are there because the Claude Tag API requires `ports`, `methods`, and `path_patterns` in the same request whenever `action` switches between allow and block. Without them, it returns `400` with no error code.

With all three set to `None`, the resulting block isn't narrowed to particular ports, methods, or paths. The hosts aren't sent, so they keep their stored values. The Claude Tag API is in beta and open only to Claude Enterprise organizations.